Kwame is prototyping a market research assistant on Claude. The news dataset he wants is split across several files on Hugging Face, and he has been downloading each one through the browser and loading them separately.

The Claude Cookbook tutorial "How to build a RAG system using Claude and MongoDB" (March 6, 2024) defines a Python helper for this, `download_and_combine_parquet_files(parquet_file_urls, hf_token)`. The first parameter is a list of URL strings, each pointing to a Parquet file that holds a sub-collection of the tech-news-embeddings dataset. The second is a Hugging Face authorization token string, which can be created or copied from the Hugging Face platform. The notebook calls it like this:

```python
from google.colab import userdata

parquet_files = [
    "https://huggingface.co/api/datasets/AIatMongoDB/tech-news-embeddings/parquet/default/train/0000.parquet",
]
hf_token = userdata.get("HF_TOKEN")
combined_df = download_and_combine_parquet_files(parquet_files, hf_token)
```

The helper returns one pandas DataFrame containing the data from the downloaded files.